A Managed Agents session of the shopping agent from Anthropic's commerce-agents repository keeps waiting whenever a presentation tool call goes unanswered, and `present_suggestions` is no exception. The answer is a `user.custom_tool_result`. Before sending it, the host app checks the payload against `shopping_agent/tools/presentation.py`, looks up titles, prices and order data by id in its own systems, and renders the outcome; `shopping_agent/enrichment.py` shows the reference join for the lookup. The event that starts this sequence is `agent.custom_tool_use`.